**Q: I always figured MCP servers only expose tools. Can they offer anything else?**

Tools are one of three. In the data layer of the Model Context Protocol (MCP), the JSON-RPC 2.0 based protocol between clients and servers, server features let an MCP server provide core functionality that includes:

- **Tools**, for AI actions.
- **Resources**, for context data.
- **Prompts**, for interaction templates.

To choose among them, ask what you are offering. Something the AI should be able to do fits a tool, data that serves as context fits a resource, and a template for an interaction fits a prompt. All three are core primitives of the MCP data layer.